**Valid range for `expires_in_seconds`? I'm writing input validation for a wrapper around Claude file uploads.**

For the Claude Files API, accept whole numbers from 3,600 through 7,776,000. The lower bound is 1 hour and the upper bound is 90 days, measured in seconds from the moment of upload. So 86,400 (one day) is fine, while 1,800 is too short, 8,000,000 is too long and 3,600.5 isn't a whole number.

The parameter is optional on `client.files.upload()` in the `anthropic` Python SDK (0.124.0 or later, no beta header). Without it, the file persists until deleted. Once set, the expiry can't be changed. Your wrapper's users should also know that a message referencing an expired file fails and that expiry isn't a guaranteed-deletion control.